**Where questions about Zoom's Unreal Meeting SDK wrapper begin**

A question about the Unreal wrapper for the Zoom Meeting SDK needs a fixed starting point, and the Zoom plugin for Claude names `../unreal/SKILL.md` as the place to read first. That direction comes from a short pointer file meant to stay stable as the entry for such questions. Within the GitHub repository `anthropics/knowledge-work-plugins`, the pointer's full path is `partner-built/zoom-plugin/skills/meeting-sdk/references/unreal.md`, which places it among the references of the plugin's Meeting SDK skill.